The CTO of a startup pays for Claude through the API, and her developers run Claude Code on that same account. After an expensive week she began asking everyone to post their session costs in chat each Friday so she could add them up.

The Claude Console already holds the controls she needs. For an API organization, Claude Code spend is managed in two ways: with the organization's spend limit and with workspaces. The organization's limit caps spend at the top level, and she can also set workspace spend limits in the Console. Cost and usage reporting is viewed in the Console too, on the Cost and Usage pages, which replaces the Friday tally.

These controls apply to organizations that access Claude Code through the Console. Claude for Teams and Enterprise plans manage spend on claude.ai.